After tidying his laptop, a developer at a news publisher reruns Terraform for the Amazon S3 bucket connected to Claude, and the apply fails at the bucket. He had saved only the `.tf` file and deleted the rest of the folder.

The Terraform file for customer-owned storage in Enterprise Frontier Safeguards (beta), which keeps a workspace's Sealed Safety Data in your own bucket, has no backend block. Terraform therefore keeps its state, its record of the resources it created, in that folder. The whole folder should be kept, including:

```text
terraform.tfstate
.terraform/
.terraform.lock.hcl
```

He has two ways to recover. He can restore the state if a copy exists, or he can run `terraform import` for the resources. Until he does one of these, the next apply fails at the bucket.